Half an hour into wiring Claude into a library's book-recommendation kiosk, a Java developer is still searching the SDK jar for a wrapper class. She wants Claude to reason before it suggests titles, and she assumes that the setting has to be packed into a union object first.

No wrapper is needed. In the Claude API Java SDK, `MessageCreateParams.Builder` has a `.thinking(...)` overload that accepts a `ThinkingConfigAdaptive` directly. That class turns on adaptive thinking, the mode in which Claude decides when and how much to think, and the one recommended for Claude 4.6+ models. It lives in `com.anthropic.models.messages`, the package used with `client.messages()`.

```java
import com.anthropic.models.messages.MessageCreateParams;
import com.anthropic.models.messages.ThinkingConfigAdaptive;

MessageCreateParams params = MessageCreateParams.builder()
    .model("claude-opus-5-6")
    .maxTokens(16000L)
    .thinking(ThinkingConfigAdaptive.builder().build())
    .addUserMessage("Suggest three novels for a reader who loved sea adventures.")
    .build();
```

The built object goes straight into the builder call, with no manual union wrapping.